Checking only the JWT's audience is not enough for a federation rule in Claude Platform's Workload Identity Federation. Anthropic refuses such a rule, and also one with no matchers, as a guard against accepting all tokens from an issuer. Pairing `audience` with `subject_prefix`, `claims` or `condition` fixes it, and the JWT must then satisfy both. These matchers live in the rule's `match` block.

```json
"match": {
  "audience": "payments-api",
  "subject_prefix": "workload:billing"
}
```